**I'm new to evaluating Agent Skills. Our rubric lists "triggering accuracy" and "isolation behavior", and I can't tell them apart. Help?**

They answer different questions. Triggering accuracy is about when an Agent Skill switches on: it should activate for relevant queries and remain inactive for unrelated ones. A classic miss is a Skill that fires whenever someone mentions a spreadsheet, even though the user only wants to talk about the data.

Isolation behavior is about whether the Skill works properly alone, with no other Skills beside it. An example failure is a Skill that points to files missing from its own directory. Both belong among the approval gates that an enterprise sets before deploying a Skill.